**What's the phone number for Anthropic support? I'd rather just talk to someone.**

There isn't one. Anthropic handles support for Claude and Claude Console accounts entirely in writing, using two channels: the support messenger, which is the help window you open from your account or the Help Center, and email. Phone support, video support and live chat with a human agent are not offered.

One exception covers Enterprise customers. If your organization is an Enterprise customer and you need a live working session, you can set one up by contacting your Anthropic account team. For everyone else, the way to get help is to open the support messenger and describe the problem in writing.